**Q: New to the TypeScript Agent SDK here. I'm getting results I never sent a prompt for, marked `task-notification`. Where do they come from?**

An `SDKResultMessage` with `origin: { kind: "task-notification" }` can come from several places. The SDK sometimes injects a synthetic follow-up turn, for instance when a background task finishes, and the result of that turn has this kind. Cloud scheduled tasks whose trigger fired arrive with it too, as do server-verified messages from your other sessions. Those last two cases each include a `subkind` as well.

If your application declares scheduled runs, their results also have `kind: "task-notification"`.